`PIP_INDEX_URL`, `pip.conf`, and `.condarc` tell Claude Science which package mirror to use on a server, lab machine, or cluster that you connect. Claude installs from the HTTPS mirror named in any of these on that machine. If the mirror needs a login, add it to `.netrc` in your home folder on the same machine.